A contracts paralegal at a software company keeps hitting the same doubt during supplier reviews: is the agreement that the vendor emailed the same as the one that was actually signed? Her company stores its signed contracts in Ironclad, so she opens both versions side by side and compares them herself.

In a vendor risk review with Claude Cowork, the Ironclad connector addresses this. If executed contracts live in Ironclad, connecting it lets Claude match the vendor's MSA and DPA to the signed record. She adds it the way she would add Google Drive or Microsoft 365, with one connector for each tool that Claude should use, and she controls its permissions and access. The Ironclad connector is optional, so a team whose contracts are kept elsewhere can run the review without it.